**Identifying an X11 display for the computer use tool**

An X11 display is identified by a number such as 0 or 1, and the Claude API computer use tool `computer_20241022` lets a definition state which one is meant. Zero is the lowest permitted value, so negative numbers are out of range. Supplying the number is not mandatory, and null is accepted as well. In the beta Messages endpoint (POST `/v1/messages`), the field for it is `display_number`:

```json
{"type": "computer_20241022", "name": "computer", "display_width_px": 1280, "display_height_px": 800, "display_number": 0}
```